The Shopify connector's scopes exclude Shopify Payments, according to the cash-flow-snapshot skill in Anthropic's small-business plugin, so payouts may not be readable: payout reads fail while order reads succeed. When that happens, Claude is told to ask the owner for the payout schedule (daily, weekly, the lag in days) and model from that. The Sources line of the forecast must say that the timing came from the owner. A settlement lag is never inferred from order dates or from another store's norm.